Changing what an Enterprise Frontier Safeguards (EFS) S3 bucket keeps does not require redoing its setup, because all seven of Anthropic's IAM roles exist from the start. Five are named ingest, read, maintenance, media-erasure and verify. Writing, listing and permanently deleting objects under `transcripts/`, without the ability to read them, falls to the transcripts role. The review role has no read access to transcripts and no way to write, alter or delete your responses. Anthropic names each review session's job in its source identity, and deletion is reserved for `anthropic-efs-review-removal`.